**Which status follows success, failure, or archiving**

After a Claude Managed Agents (beta) session completes its work, its status becomes `idle`, so code that waits for `terminated` as a success signal is watching the wrong value. A different outcome follows when the session hits an error that it cannot recover from, or when it is archived. Both of those events end the session, and the status that reports an ended session is `terminated`.